**Are input and output token prices the whole pricing story for Claude?**

*I'm estimating costs using $2 per million input tokens and $10 per million output tokens for Claude Sonnet 5.6. I assumed that's all there is. Anything missing?*

Those figures are the correct base token prices for Claude Sonnet 5.6, but they leave out part of the picture. Claude Platform pricing also includes batch discounts and prompt caching rates. Anthropic lists both in its complete pricing documentation at https://platform.claude.com/docs/en/about-claude/pricing.

If your design uses batches or prompt caching, take the numbers from that page before you finalize the estimate. Look up caching for the exact model you plan to run, because the price of a cache read differs from one Claude model to another and no single figure applies to all of them.